The dsar-response component of the Privacy Legal plugin, listed on the Claude marketplace, walks a user through a Data Subject Access Request (DSAR) and drafts the response. It also handles deletion, portability and correction requests. Among the steps named in the plugin's listing are verifying identity, locating data system by system and assessing exemptions.